**Migration note: what happens to `inference_geo` when an application changes platform**

An application on the first-party Claude API sends `inference_geo: "us"` with its `POST /v1/messages` calls to a Claude 4.6 or later model. That parameter selects where model inference runs for the individual request. The application could also rely on a default set for its whole workspace. How much of this setup carries over depends on the destination.

**Claude Platform on AWS.** The parameter is available, so the request field stays.

**Claude Models on Google Cloud (Anthropic managed).** The parameter is available here too, but a workspace default of `"us"` cannot be recreated. Every workspace permits all inference geos and defaults to `"global"`, the Claude Console displays both settings as read-only, and workspace geo is not configurable either. An application that depended on its workspace default must now put `inference_geo: "us"` on each request to keep US-only inference.

**Claude Models on Google Cloud (Google managed) and Amazon Bedrock.** The parameter is not applicable. The endpoint URL or the inference profile determines the region, so the choice moves out of the request body. The two Google Cloud offerings have similar names and behave differently, and the same holds for Claude Platform on AWS and Amazon Bedrock.

**Claude in Microsoft Foundry.** The parameter is not applicable. For deployments hosted on Azure, the US Data Zone Standard deployment type keeps inference within the United States.

**OpenAI SDK compatibility endpoint.** A change of client can matter as much as a change of cloud: `inference_geo` is not available through this endpoint.